**Can Claude actually make business cards and flyers, or does it only write text?**

*I always thought of Claude as a writing tool. A friend says it designed her shop's flyer. Is that real?*

It is. Claude can read images, process design references and write code, and those three abilities together let it generate visual brand materials. Business cards, flyers and other marketing pieces are all within reach. Upload your branding guidelines and Claude matches them, producing files that you can send to a printer or edit yourself. Your friend most likely shared her style guide, described the flyer she wanted, and received a finished design that followed her colors, typography and spacing.